**Running shell commands in the TypeScript Agent SDK**

To run a shell command, an agent on the TypeScript Agent SDK needs to supply nothing more than a `command` string. It can add a `timeout` in milliseconds, attach a `description`, send the command to the background with `run_in_background`, or set the boolean `dangerouslyDisableSandbox`.

```typescript
const input: BashInput = {
  command: "npm test",
  description: "Run the test suite",
  timeout: 120000,
  run_in_background: false
};
```

These fields make up `BashInput`, the input type of the built-in Claude Code tool called `Bash`.